**My admin just turned a model back on in Bedrock, but Claude Code still acts like I can't use it. Why?**

Claude Code is probably remembering an earlier refusal. At startup on Amazon Bedrock, Claude Code runs startup model checks to see whether your account can invoke the models it plans to use. When a check finds a model your account can't invoke, Claude Code can keep that refusal on your machine for up to a day.

You don't have to wait the full day if the model your administrator re-enabled is a current default model. Start Claude Code at least ten minutes after the last check, and you can use the model again. Setting `CLAUDE_CODE_SKIP_MODEL_ACCESS_MEMORY=1` stops Claude Code from remembering refusals at all.